When a turn needs more output or more time than one Messages API request allows, Claude Platform on AWS can continue it with Claude Haiku 5.5, Claude Sonnet 5, Claude Sonnet 5.5, Claude Sonnet 5.6, Claude Opus 4.8, Claude Opus 5, Claude Opus 5.5, Claude Opus 5.6, Claude Fable 5, Claude Fable 5.1, or Claude Fable 5.2. The Claude Mythos family is absent from that set. The beta feature behind this behavior, which relies on a resumption token, is Resumable Messages.